**Keeping a `401` distinguishable from a network failure**

A `401` from a remote MCP server looks the same as a network failure to the Claude Office add-ins on a third-party platform when the error response omits one CORS header. For that reason all of the connector's responses, errors included, carry `Access-Control-Allow-Origin` set to `https://pivot.claude.ai` or `*`. The browser's preflight must get a 2xx status with no demand for credentials, which this `OPTIONS` request checks:

```bash
curl -si -X OPTIONS https://mcp.example.com/mcp -H "Origin: https://pivot.claude.ai" -H "Access-Control-Request-Method: POST" -H "Access-Control-Request-Headers: content-type,mcp-protocol-version"
```